ZDR, short for zero data retention, is listed as not eligible for Claude Managed Agents (beta), and that includes session threads, the per-agent threads of a multiagent session. One exception exists: self-hosted Managed Agents under Legacy ZDR. Sessions are stateful resources, and a session's transcript persists until you delete it.